`cross-product-troubleshoot-user-connectivity` is a skill in the Zscaler plugin for Claude that troubleshoots user connectivity issues spanning four Zscaler products: ZPA (private access), ZIA (internet access), ZDX (digital experience) and ZCC (client connector). It investigates end-to-end. The first step looks at ZCC client status and enrollment, and the second looks at ZDX digital experience scores and metrics.